**Q: What changes for Auto mode in Claude Desktop on 3P once Claude Code's built-in safety check ends? Does `autoModeEnabled: false` stop all checks going to our provider?**

No, `false` doesn't stop them all. Once the built-in check ends:

- Where Auto mode (Claude deciding which actions need approval) is allowed, other modes can also send session details, such as folder paths and a user name, to your provider for browser actions.
- In Auto mode, if a needed check gets no result, Code asks the user or refuses the action. The Claude tab and scheduled tasks refuse.
- Even with `autoModeEnabled` set to `false`, your provider checks the Claude tab's Manual shell commands, except on older Bedrock models and gateways with server-side checks off.

Until then, the built-in check steps in.